A technical lead at a fitness studio chain is deciding how members will attend live classes from the company's iPhone and Android app. One engineer proposes building the video screens from scratch. Another wants Zoom's own meeting interface.

The "React Native Meeting Embed" guide in the partner-built Zoom plugin for Claude (GitHub repository anthropics/knowledge-work-plugins) gives three conditions for using its flow, and the lead can test the project against each:

1. The iOS/Android app already uses React Native.
2. Joining or starting a Zoom meeting has to happen inside the app's navigation.
3. The team wants the Zoom Meeting SDK UI from the React Native wrapper, not a custom video stack.

The studio's app is in React Native and classes should open within it, so the third condition decides. Choosing Zoom's interface fits this flow, while building custom video screens falls outside it.